Kenji scripts the emergency shutdown for his company's agents and asks what happens if part of it breaks halfway, for instance on a machine whose disk has filled up. The script calls `agentpolicy stop`, the kill switch in the openshell-policy reference of `anthropics/claude-quickstarts` for Claude Managed Agents on NVIDIA OpenShell.

A stop has several steps: recording it in the ledger, locking down and stopping sandboxes, and interrupting sessions. If one step fails, the others still run, and the command says which failed and exits non-zero, so his script can check the exit code.

Writing the record is one of the steps that can fail. With a full disk the sandboxes are still halted, but the command says in capitals that the dispatcher, which hands sessions their sandboxes, will go on serving those sessions until the stop can be written.